Neither US GAAP nor IFRS permits extraordinary items on the income statement, according to a reference list that also calls for reporting discontinued operations apart from the rest, net of tax. The same list requires a separate line for income tax expense, a split between operating and non-operating items, and inclusion of every income and expense item recognized in the period. It is the ASC 220 / IAS 1 portion of the GAAP presentation requirements in the financial-statements skill of Anthropic's finance plugin.